Aisha, a paralegal, sometimes types items into her shared to-do file by hand, and she wants her lines to match the ones Claude writes.

The task-management skill of Anthropic's productivity plugin (in anthropics/knowledge-work-plugins) sets the line format for `TASKS.md`, the markdown file that both Claude and the user edit. An open task and a completed task look like this:

```markdown
- [ ] **Task title** - context, for whom, due date
- [x] ~~Task~~ (date)
```

An open task has an empty checkbox, a bold title, a hyphen, and then the context, the person it is for and the due date. Additional details go in sub-bullets under the task. A completed task has a checked box, the title struck through with double tildes, and a date in parentheses. Aisha can copy either line and replace the placeholder words with her own.